The `invalid_request_error` type, returned with HTTP status 400, is what the Claude API uses when the `anthropic-workspace-id` header is present but its value isn't a valid workspace ID. The accompanying message reads `anthropic-workspace-id header must be a valid workspace ID.` A workspace ID looks like `wrkspc_01AbCdEfGhJkLmNpQrStUvWx`, and you can copy it from the **ID** column of the Workspaces page in the Claude Console.